**Hiding a tool versus approving its calls (Claude Agent SDK)**

Two separate questions arise when scoping tools in the Claude Agent SDK. The first asks whether a tool is in Claude's context at all, which is called availability. The second asks whether Claude Code approves a call once Claude makes it, which is called permission. For the first, use the `tools` option or put a bare built-in name like `"Bash"` in `disallowedTools`. For the second, use `allowedTools` or a scoped rule like `"Bash(rm *)"` in `disallowedTools`.

```typescript
// Availability: Bash is not in Claude's context
options: { disallowedTools: ["Bash"] }

// Permission: Bash stays, matching calls are denied
options: { disallowedTools: ["Bash(rm *)"] }
```